An operations lead at a moving company has old versions of a job post, an interview guide and an offer letter. Before handing them to Claude, he is curious what kinds of omissions it might point out in each.

The job-post-builder skill in Anthropic's Small Business plugin has Claude compare each existing document with a matching reference file and ask one merge question about the gaps before writing. Its example questions flag different gaps per phase. In Phase 3, the sample job post lacks an opening hook or a description of what success looks like in year one. In Phase 4, the sample interview guide lacks an interview stage map or a debrief guide. In Phase 5, the sample offer letter lacks an at-will employment clause or a legal review disclaimer.

These are examples, and his own question depends on what his documents lack. Claude adds the missing components only if he confirms.